Price changes on a vending-machine network must never go live unseen, the operations lead says. The developer's first attempt was a line in the prompt telling the agent to check with someone before repricing.

Claude Managed Agents (beta, via `client.beta` in the TypeScript SDK) offers a setting on the tool itself:

```ts
permission_policy: { type: 'always_ask' }
```

Calls to a tool with this policy evaluate to `ask`. The tool-use event arrives with `evaluated_permission === 'ask'`, and the session goes idle until the client sends a `user.tool_confirmation` event whose `result` is `'allow'` or `'deny'`.

Async tools are the exception to that idle: only the call itself waits, and the session might not go idle at all. The repricing prompt in the operations console should therefore open when the tool-use event with `ask` appears, since waiting for `session.status_idle` could leave the request unanswered.